**Q: Any numbers on whether shopping agents built on Claude move sales?**

A: Anthropic gave two figures when it announced its blueprint for building commerce agents on Claude. It said that retailers running shopping agents on Claude have seen carts up to 35% larger, and shoppers 60% more likely to complete a purchase. The cart number is worded as "up to" 35%, so it is an upper figure and not a typical one. Both are Anthropic's own claims about what retailers have seen. A shopping agent here is an AI agent that lets customers search for, compare and buy products in plain language.